**Worked example: filling a Saturday shift with Planday in Claude**

A manager has connected the early-access Planday integration to Claude and wants to settle the coming schedule by conversation. The questions in the first three steps are the examples given in the integration's marketplace listing, which presents asking Claude as a way to save time and avoid switching tabs.

1. **See the current cover.** The manager asks who is on shift next Saturday.
2. **Check leave.** The next question is how much annual leave Anna has remaining.
3. **Check working time.** Before booking James's next shift, the manager asks Claude to verify his working-time compliance.
4. **Draft, assign and publish.** The integration lets users take shifts through these actions individually, so the manager has a shift drafted, assigned to James and then published.

For a broader job, the manager could instead ask Claude to factor in upcoming events and help coordinate next week's schedule.

Five of the integration's tools relate to shifts: `list_shifts`, `create_draft_shift`, `assign_shift`, `publish_draft_shifts` and `approve_shift_swap`. The three middle names match the draft, assign and publish actions of step 4.

Permissions limit every step. According to the listing, each action respects the Planday permissions that the user already holds. This manager reaches only manager-level data, an employee using the integration sees only their own information, and nothing is surfaced that the same person could not normally get inside the Planday app.